### Anatomy of an `agent.custom_tool_use` event

`agent.custom_tool_use` is the Claude Managed Agents event that signals a call to a custom tool. Its `name` identifies the tool, its `input` holds the arguments, and its `evaluated_permission` (allow, ask or deny) determines how the client handles the call. The functions that execute the tool and obtain approval are written by the developer; `call_tool(name, input)` and `approved_by_user(name, input)` are example names. A Python outline:

```python
match event.evaluated_permission:
    case "allow":
        output = call_tool(event.name, event.input)  # then send the result
    case "ask":
        approved = approved_by_user(event.name, event.input)  # then send the confirmation
# deny: do nothing
```